**Which Admin API calls actually put an organization webhook endpoint's data under our customer-managed key?**

It depends on the value, assuming your default workspace uses a customer-managed encryption key (organization webhooks are in beta on the Claude API).

- `name` and `description` are encrypted with the key by a create request (`POST /v1/organizations/webhooks`) or by any update (`POST /v1/organizations/webhooks/{webhook_endpoint_id}`), whichever field the update changes.
- The signing secret is encrypted with the key by a create request or by replacing the secret (`POST /v1/organizations/webhooks/{webhook_endpoint_id}/regenerate_signing_secret`).

Creating an endpoint therefore covers all three values in one request. An update covers only the first two, and replacing the secret covers only the secret. Each request needs the `anthropic-beta: webhooks-2026-10-07` header, which the SDK and the CLI send for you.